Long ago, someone at a parking-garage operator limited AWS key access to the office network's addresses. Now the developer of its signage-text generator wants Claude to use a company-held key and is checking what might block him.

Customer-managed encryption keys (CMEK) with AWS KMS depend on access on both sides. The IP rule comes first: any IP restriction on AWS KMS access has to allow Anthropic's outbound IP addresses, so the office-only list must be extended.

In AWS, he also needs to be able to create keys and set their policies, which means `kms:CreateKey` and `kms:PutKeyPolicy`.

In Claude, the required role depends on the product. Claude Platform calls for an Organization Admin, while Claude Enterprise calls for an Owner or Primary Owner. His generator runs on Claude Platform, so the Claude part of the setup goes to an Organization Admin.